**Claude Managed Agents on Amazon Bedrock in the Python SDK**

Claude Managed Agents on Amazon Bedrock became supported in the Anthropic Python SDK with version 2.16.0, released on 2026-12-01. Python projects that use Managed Agents through Bedrock therefore need 2.16.0 or a later version of the SDK. The release listed one other API feature next to it, a new error code named `storage_not_ready`.